An invoice extractor might require a due date that some invoices never state. Faced with that gap under structured outputs or strict tool use, Claude Sonnet 5.6 can fabricate a date or return output that misses the schema. Telling the model in the prompt to use `null` isn't enough, because the schema itself has to permit it. One way to allow the missing value is to add a `{"type": "null"}` branch to an `anyOf` for that field.